**Q: What are the steps to get phone notifications from Claude Code Remote Control?**

Claude can send pushes while Remote Control, the link between your local Claude Code session and the Claude mobile app or claude.ai/code, is active. Keep feature-flag fetching on, then:

1. Download the Claude app for iOS or Android.
2. Sign in with the same account and organization you use for Claude Code in the terminal.
3. Accept the notification permission prompt from the operating system.
4. In your terminal, run `/config` and enable **Push when Claude decides** for proactive notifications, **Push when actions required** for permission prompts and questions, or both.

The last step happens in the terminal, so installing the app alone doesn't finish the setup.